A Content Security Policy error that names `frame-src` appears in the developer console when Claude didn't allow an embedded site's origin for an MCP App view. The view is the rendered instance of the app's UI in Claude, and the embedded site is the website that it loads in an `<iframe>`. With this error, the site's server receives no request at all, because the block happens on Claude's side before the site is contacted.